**How was this document labeled when someone attached it?**

Tomasz administers Microsoft tools at an engineering firm. He has been opening chat attachments one by one to see how each document was marked, and he would like a notification instead.

The Claude Compliance API's Get chat messages endpoint (`GET /v1/compliance/apps/chats/{claude_chat_id}/messages`) carries this information. Each upload in a message's `files` array has a `purview_sensitivity_labels` field, which gives the Microsoft Purview sensitivity labels that the file had when it was uploaded. The field takes one of the forms Found, NotApplicable, Unreadable or NotChecked, or it is null.

Tomasz can raise his notification from this field, but he should not record it as the file's verified classification. The values come from unsigned text inside the file, which makes them a signal to alert on and not proof of how the file is classified.